**Worked Example: Two Intakes in One Clinic**

Suppose a law school clinic handles both immigration and family matters and uses Claude for Law School Clinics, the `legal-clinic` plugin in Anthropic's claude-for-legal GitHub repository. A student has two new clients to interview with the plugin's `/client-intake` skill. The skill's practice-area intake templates sit in `legal-clinic/skills/client-intake/references/intake-templates/`, one file per area the clinic handles, so each of the two matters has its own file.

*First client: an immigration matter.* The relevant file is `immigration.md`. Its topics are the client's status, entry, prior applications, country conditions, family, criminal history and timeline. A template in this plugin supplies more than topics: it gives the questions, the sequence for asking them, and notes on handling sensitive subjects. Criminal history is one such subject in an immigration intake. On reaching it, the student explains to the client why the question is being asked.

*Second client: a family matter.* Here the student works from `family.md`, which covers five topics: relationship, children, safety, existing orders and timeline. The format matches that of the first file, with ordered questions and notes on sensitive handling.

The word "family" plays two roles in this example. For the first client it is one of seven topics inside the immigration template, and for the second it names the practice area and the file.

Whatever the plugin produces from either intake is a draft that the student analyzes and a supervising attorney reviews.